Watching Claude clean up a spreadsheet, a program analyst sees it run several commands and open a web page without once asking her. She reports this as a fault. In Chat and Cowork in Claude Desktop on Claude for Government, it is the default behavior.

Shell commands run without a prompt because they run inside the sandbox virtual machine, a dedicated local environment for commands and model-written code. Web page fetches also run without a prompt in both modes, and each is checked against the egress allowlist that administrators manage with **Allowed network hosts**. One exception applies to older releases: in Chat on Claude Desktop versions earlier than 2.110.0, every shell command prompts regardless.

An administrator who wants prompts can turn on **Require approval for each command** on the **Shell commands** card or **Require approval for each fetch** on the **Web fetch** card.